A ticketing platform for local theaters has just rolled out a new key for its Claude API support assistant. The developer suspects that a forgotten cron job may still read the old one, and she wants a way to switch it off that she can take back.

The old key is a legacy workspace key, which acts as no one. On Claude Platform, retire it in three moves. First, disable it on the API keys page in the Claude Console (`platform.claude.com/keys/api-keys`). Next, confirm that requests still succeed. Only then delete it.

The order matters because **Disable** can be undone and **Delete** is permanent. If the cron job fails while the key is disabled, **Re-enable** turns the key back on. One exception applies: a key can't be re-enabled while **Allow creating new API keys** is turned off.